# Decision guide: which module of the Vertex AI course fits the question?

The Claude Academy course "Claude with Google Cloud's Vertex AI" is meant for using Claude by way of Google Cloud's Vertex AI. This guide matches three common needs to a module.

**You want to measure how well a prompt performs.** Choose "Prompt evaluation". It walks through a typical eval (evaluation) workflow, generating test datasets and running the eval. Grading gets two separate lessons, one on model-based grading and one on code-based grading.

**You want Claude to answer from retrieved text.** Choose "Retrieval Augmented Generation", abbreviated RAG. The lessons start with text chunking strategies and text embeddings, present the full RAG flow, and then implement it. BM25 lexical search, a multi-index RAG pipeline, reranking results and contextual retrieval complete the module.

**You want to work with the open standard MCP.** Choose "Model Context Protocol", which is what MCP stands for. It covers MCP clients, defining tools with MCP, the server inspector and implementing a client. Resources and prompts each have two lessons: defining and accessing resources, then defining prompts and using prompts in the client.

**Where these sit in the course.** The course opens with Accessing Claude with the API, and Prompt evaluation is second. Prompt engineering techniques and Tool use with Claude come next, which makes Retrieval Augmented Generation fifth. Features of Claude is sixth, Model Context Protocol is seventh, and Agents and workflows and the Final assessment close the course.